**Agent skills for accelerated computing, from NVIDIA**

Anyone looking for agent skills aimed at accelerated-computing workflows can find a set in the Claude marketplace that NVIDIA itself made. The skills come packaged as a plugin, and their starting point is cuOpt vehicle-routing optimization. That plugin is called NVIDIA Skills, and its marketplace page is claude.com/marketplace/plugins/nvidia-skills, where the entry is marked "Made by NVIDIA."